A developer using Managed Agents can't have a refused turn retried automatically on another model through the `fallbacks` field, and has to handle that turn separately. A developer calling the Messages API can use the field, on either Claude Models on Google Cloud (Anthropic managed) or the Claude API. The status on both platforms is beta, limited to select models. This is the availability of server-side fallback.